**Which source name reads which settings in a Claude Code mod**

To read the settings in `.claude/settings.local.json`, a Claude Code mod asks for `local`; for `.claude/settings.json` it asks for `project`, and for `~/.claude/settings.json` it asks for `user`. Managed settings go by `policy`. Anything supplied with `--settings` or as the SDK's inline settings goes by `flag`. The mod passes one of these names as the `source` argument of `$.settings.read`, in the mods API that hooks receive as `$`.

```javascript
const localSettings = await $.settings.read({ source: 'local' })
```